`toolChoice` in Java and PHP, `ToolChoice` in C# and Go, and `tool_choice` elsewhere are SDK spellings of one Messages API field. On Claude Opus 5.6 (`claude-opus-5-6`) that field is limited to two types: `auto`, which is the default, and `none`. Sending a different type can return a 400 error. Because neither of the two types forces a tool call, a developer who needs Claude Opus 5.6 to use a tool asks for the call in the prompt.